**Checkpointing after every page: good habit or bug?**

*In other systems I save my position after each page. Should I do that with `before_id` on the Claude Compliance API Activity Feed and mark the run as synced?*

Hold the save until `has_more` is `false`. A request with `before_id` returns the page adjacent to the cursor you passed, so repeated requests move toward the present one page at a time.

While a response shows `has_more: true`, you have not caught up. The pages still unfetched are the newer ones, lying between that response's `first_id` and now. They stay unread until the loop finishes or runs again. Advance the cursor in memory as you page, and persist it, along with your synced status, only after the final page.